To get a particular task performed and outputs produced on Anthropic's managed agent harness, a developer launches something that ties two existing definitions together. One is the agent (what Claude is equipped with) and the other is the environment (where it runs). The launched thing is a live instance of that agent, working within that environment on the task at hand. Claude Managed Agents, a beta product, calls it a session.